A computer science student has made a small change on her laptop and wants fast feedback, but she has no test server running.

The CLAUDE.md guide in Anthropic's anthropic-sdk-rust repository names three tools to call directly for a quick check:

```sh
cargo fmt
cargo clippy
cargo test
```

The scripts `./scripts/lint` and `./scripts/test` go further, because they also run without the default features.

Only `tests/resources` needs the mock server, and everything else in `tests/` needs nothing running. She can set `SKIP_MOCK_TESTS=true`, but then the tests in `tests/resources` return at once and check nothing, so their passing tells her nothing about her change. If she touched documentation, that is tested too: the examples in the README and in doc comments compile as doc tests.